**My manager wants a quick summary before we move from Claude Opus 4.6 to Claude Opus 4.7: price, strengths, risks?**

Claude Opus 4.7 launched on April 16, 2026.

- **Price:** $5 / $25 USD per MTok (million tokens), the same pricing as Claude Opus 4.6.
- **Strengths:** at launch, Anthropic called it its most capable model for complex reasoning and agentic coding.
- **Risks:** Claude Opus 4.7 includes an updated tokenizer, and it has API breaking changes compared with Claude Opus 4.6.

The third item is the one to raise with your manager. Matching prices don't make the upgrade a drop-in swap, and Anthropic directed developers to review the migration guides before upgrading. Schedule that review ahead of the model change.